Eighty minutes of a ninety-minute weekly update can go to finding things. Preparing for a meeting can mean pulling up the invite, the three most recent docs the attendees touched and the project's Slack channel, while returning from a single day off can cost half a day of catch-up. These three examples illustrate how much of a knowledge worker's time is lost to hunting for context, and they come from Anthropic's product guide for Claude Cowork, which uses them to describe work that fills the day without being the job itself.